A text-adventure game built on the Messages API modifies earlier parts of the conversation history before sending each new request. The developer suspects that some of those edits are invalidating the `thinking` blocks in the history. He doesn't know which edits are responsible or how much of it is happening, and the history-handling code is spread over several files.

This is the job of the `preserved-thinking-migration` subcommand in the `claude-api` skill, an open-source Agent Skill that comes bundled with Claude Code and equips Claude with current Claude API reference material. The subcommand covers three steps: finding the history edits that invalidate `thinking` blocks, measuring them, and fixing them. Those steps answer his questions in order: where, how much, and what to change.

From the game's project, he types:

```text
/claude-api preserved-thinking-migration
```